Reading, changing or removing one particular article in Zoom Virtual Agent's Knowledge Management API takes a path with two parameters, `{kbId}` and `{articleId}`:

```
/km/kbs/{kbId}/articles/{articleId}
```

An update is sent with PUT, a deletion with DELETE and a retrieval with GET. The Zoom plugin for Claude, in its Virtual Agent endpoint inventory, gives these operations the IDs `UpdateArticle`, `DeleteArticle` and `GetArticle` respectively.